A solo developer making a library catalog chatbot has started writing a loop that sorts through Claude's several tool requests, runs each, and packs the answers into a message. He has no special needs about order or retries and wonders whether this plumbing is his job at all.

For most applications it isn't. The Tool Runner in the Claude SDK handles responses that contain multiple tool calls and formats the results, so the developer doesn't write that handling. A catalog bot doing ordinary title and availability lookups is a good match.

Manual handling of parallel tool use is the choice when an application needs direct control over how the calls run, such as custom batching, ordering, or error handling. If the bot later had to place holds in a strict sequence and skip the rest after a failure, that would be a reason to write the loop by hand.